Running `kubectl` against her cloud provider's cluster, an engineer at a translation bureau notices that Services get addresses outside the usual private blocks. The glossary MCP server she wants Claude to use is one of those in-cluster Services.

This matters for MCP tunnels on Claude Platform (research preview), because the tunnel stack applies upstream IP validation to the MCP servers it routes to. Some managed Kubernetes distributions allocate the Service CIDR, the address range that Services draw from, outside the standard private ranges.

The adjustment is needed when both conditions hold: the cluster uses such a range, and the entries under `gateway.config.routes` target in-cluster Services. She then adds `gateway.config.upstream.allowed_ips` to the `values.yaml` she passes to the Anthropic Helm chart. The natural moment is the same edit in which she defines her routes, before rendering and installing the chart.